**Streamable blocks that depend on the model**

Among the thinking-related features of the Claude API is one whose output arrives as blocks within the response and can be received through streaming. An application cannot assume that these blocks will be present with any Claude model it picks, because the model determines whether they are written. Claude Platform calls this feature progress updates.